Six Claude 4-series model IDs support structured outputs, the stable Claude Platform feature that makes a response follow a JSON schema sent with the request. Four are Opus models: `claude-opus-4-8`, `claude-opus-4-7`, `claude-opus-4-6` and `claude-opus-4-5-20251101`. The other two are the Sonnet model `claude-sonnet-4-6` and the Haiku model `claude-haiku-4-5-20251001`. The IDs for Opus 4.5 and Haiku 4.5 end in a date suffix.